**What does the API compare when I return a thinking block?**

*New to this. Turn one works on Claude Opus 5.6, then a later turn fails with a message about a "different conversation." It's the same chat!*

A thinking block is the part of a response that carries the model's reasoning, and your code sends it back as history. When it does, the API checks that everything before that block is unchanged: the system prompt, the tools, and the messages. On Claude Opus 5.6, a Messages API request that fails this check returns a "bound to a different conversation" 400 error by default.

Look for code that rewrites the system prompt, alters tools, or modifies earlier messages between turns. The identical request might succeed on Claude Opus 5.5, so teams still on that model should check for such edits before switching.